A platform engineer's managed connector runs at `mcp.example.corp`, but the files it offers sit at an `https` address on a separate storage host, and the transfers don't go through. In Claude Desktop on 3P, when a managed MCP server keeps its files at an `https` address on another host, the administrator adds that host by its full name to the egress allowlist, the list of hosts that Claude may reach.

To learn which name to add, the engineer opens `main.log` in the logs directory. In Claude Desktop 19.56994.0 or later, that file names the host whenever Claude Desktop refuses a file's host.

Allowing the host has a wider effect than file exchange: Claude's shell commands and Web Fetch can then reach that host too.